Among the reasons to set up a linked cloud account, which is a cloud account that you've proved to Anthropic you administer, two are easy to miss. The first is sending user profile IDs from Amazon Bedrock or from Claude Models on Google Cloud (Google managed). The second is growth: you start to use Claude in another AWS account, Google Cloud project, or Azure subscription, and it needs the same Anthropic programs that you have elsewhere.